Friday is the expiry date, and the renewal that a hotel-housekeeping app's founder attempted on Monday was rejected over a comment. She has written to her Anthropic account team and hopes the attempt paused the clock.

It did not. On the Security posture page in claude.ai, an attestation (the value saved on a control) can have an end date, and a refused renewal leaves that date where it was. The date arrives even while she waits for an answer, and the attestation then ends.

Two things follow after Friday. Anthropic keeps storing the ended attestation and its comment, so expiry does not lose the text, whereas clearing the attestation would delete it irreversibly. And the refusal outlasts the date: reaching the end date does not end it, so waiting until Saturday to save again is no way around the message.